A legal operations analyst tracks a few dozen entities and finds the plain text deadline list too long to scan. The entity-compliance skill in the corporate-legal plugin (anthropics/claude-for-legal) tells Claude to offer a dashboard with its report when the tracker covers more than about 10 entities, or any time the user asks. Her tracker is well past that size, but a colleague with only a handful of entities could get the offer by asking.

The skill shapes the dashboard for this output in three parts. One gives counts by filing status: overdue, due soon, filed and unknown. Another gives counts by good-standing state. The third is a sortable entity table with jurisdiction, filing type and next due date. The general pattern comes from the plugin's CLAUDE.md, under `## Outputs → Dashboard offer for data-heavy outputs`.